"Our bill dropped, so why does it feel no faster?" asks the maker of a browser extension that rewrites email subject lines. She added `cache_control` markers to its Claude API calls, and her before-and-after timings are indistinguishable.

Nothing has to be broken for this to happen. Prompt caching saves time by skipping the reprocessing of the cached prefix, and the time saved scales with how much is cached. Her prompt is short, so the seconds saved can be too small to measure even while the cost saving is large.

When the measured seconds do not move, caching is not a latency lever for that workload. She stops counting it as a speed fix, decides whether to keep it purely on cost grounds, and looks to other changes for the wait her users notice.